**When to send `anthropic-workspace-id` to the Claude API**

*My Developer API key is scoped to our whole organization. I'm using Anthropic's client SDK, so it handles every header for me, doesn't it?*

Not this one. With a Developer API key scoped to the organization, Claude API requests need the `anthropic-workspace-id` header, and you pass it yourself even when using the client SDK. Its value is the ID of the workspace the request runs in:

```
anthropic-workspace-id: wrkspc_01AbCdEfGhJkLmNpQrStUvWx
```

That ID is an example, so substitute your own workspace's. The headers the SDK does send automatically are the authentication header, `anthropic-version` and `content-type`. The workspace header is equally required on direct HTTP requests made with an organization-scoped key.